**Reference: the Quality Register page, top to bottom**

The Claude for Manufacturing plugin fixes the layout of its Quality Register, the live dashboard titled `<Site>: Quality Register` that tracks nonconformances (NCRs) run through the plugin. A banner comes first, and it warns that the page is "Not your full quality library." Four parts follow in this order.

1. **Header counts.** The page shows three counts: open, overdue and awaiting approval. Each one is printed from the records and has example rows beneath it.
2. **Open items table.** Rows with a customer-escape clock lead, with the soonest deadline at the top, and the remaining rows follow by age. The nine columns are NCR, part, lot, status, 8D step, owner, due, escape clock and age in days. NCR, part and lot numbers are set in mono. Where nobody has assigned an owner, the cell reads *unassigned* and is never left blank.
3. **Recurrence and supplier-caused flags.** A recurrence whose previous fix did not hold is flagged on its row. The supplier-caused flag is shown here only as a flag, since `command-center.md` keeps the supplier signal on its own Supply Chain page.
4. **Closed items.** These sit in a collapsed `<details>` section, each with its close date.

Status appears as a pill, and the pills reuse the semantic colors that the plugin already has:

| Color | Used for |
|---|---|
| `--critical` | an escape clock running or overdue |
| `--warn` | awaiting approval or blocked |
| `--good` | closed |